"Start with one hook" and "Test thoroughly" are the first two migration tips in the plugin-dev toolkit's hook migration guide (anthropics/claude-plugins-official). The first tells Claude Code plugin authors not to migrate everything at once when moving from command hooks, which run scripts, to prompt hooks, which an LLM evaluates. The second asks them to verify that the new prompt hook catches what the command hook caught.